Meera runs operations for a small online bookshop. Her team already uses an AI coding agent for most of its development work, and she wants that agent to help with the checks that tell her whether the shop is up. She asks a colleague whether anything in the Claude marketplace covers this.

Her colleague points her to the Checkly plugin, listed at claude.com/marketplace/plugins/checkly. The listing describes it as "Checkly skills for creating, testing, and managing monitoring checks with AI coding agents." That matches her goal closely, because she needs to write new checks, try them out and keep them in order afterwards, and she wants an agent involved in each step. To get the plugin, Meera opens the listing page and selects "Add to Claude", which opens in a new tab.